Corrected box scores get patched into old conversations at a sports-recap service before it generates follow-up summaries in bulk. An engineer wrote in the team's notes: "Claude's earlier reasoning is always discarded after a correction, so nothing needs configuring."

"Always" is too strong. The service uses Message Batches, and patching the history makes later thinking blocks fail the prefix check, because content before them changed after Claude produced them. When an item leaves `prefix_mismatch_behavior` unset, the API drops those invalid blocks, but some models can let them through instead. The item gets no 400 error in either case.

An item that should not depend on the model's default can state its choice in `params.thinking`:

```json
"params": {"thinking": {"type": "adaptive", "block_binding": {"prefix_mismatch_behavior": "drop_block"}}}
```

The setting's beta header is `anthropic-beta: thinking-binding-controls-2026-08-01`.